Coaches using a match-analysis assistant want to hear about the first half's footage as soon as it's processed, even though the second half takes minutes more. Relying on Claude's ordinary text hasn't been dependable.

The assistant runs on async tools in the Claude Messages API, where slow calls are answered with `status: "running"` and Claude calls `wait` when idle. A report written just before `wait` can arrive, on some models, as a `thinking` block that's empty at the default `thinking.display`. The remedy is a tool that sends the user a message. Anthropic's sample, `send_to_user`, isn't tied to one model. Two steps set it up:

- Declare it in `tools` on the first request, like the wait tool.
- In the system prompt, tell Claude to use it for such reports and to reply in ordinary text when no call is running.

This makes delivery more likely without guaranteeing it.